**Session budgets and a run's ending notice**

A session budget can pause a Claude Managed Agents (beta) session, and that pause delays what normally follows the end of a dynamic workflow run. Ordinarily the server sends the agent an ending notice after `workflow_run.status_ended` and the agent takes a turn on it. For a run that ends while the session is paused at its budget, the agent's turn comes only after the client raises or removes the budget.